**Finding code execution usage in a Claude response**

To track how much a Messages API request used Claude's code execution tool, look in the same `usage` object that holds the token counts, `input_tokens` and `output_tokens`. Next to them is a `server_tool_use` object containing the number for this tool. The full path to read is `usage.server_tool_use.code_execution_requests`, shown here in a sample response fragment.

```json
{"usage": {"input_tokens": 105, "output_tokens": 239, "server_tool_use": {"code_execution_requests": 1}}}
```